A paralegal named Owen turns every setting as high as it goes, even when he only wants a meeting note tidied up. He assumes more is always better, and he reaches his monthly spend limit long before his colleagues do.

Two choices in Claude Enterprise drive this. The first is the model, which has a direct and significant impact on spend. The second is effort level, meaning how much thinking Claude applies to each response. Users can choose it themselves, and higher effort levels consume more tokens than lower ones.

Owen should reserve Max effort for only the most demanding tasks and use lower effort for routine ones like the meeting note. His admin can help by giving the whole team clear guidance on which model suits which task, which is one of the most impactful things an admin can do about consumption.